**Error events over SSE and the SDK's retries**

An error event is how a failure shows up inside a Claude API streaming response delivered over server-sent events (SSE). Such an error can happen after the API has already sent status 200, so the standard HTTP error handling does not apply to it. The SDK will not retry an error that occurs in a stream. Catching it is the job of your own code.